**change-request**

`change-request`, one of the skills in the Operations plugin for Claude, creates a change management request that contains an impact analysis and a rollback plan. According to its marketplace description, it is meant for cases such as proposing a system or process change that needs approval, or preparing a change record for review by a CAB (change advisory board).